Attestation under App Attest, as used with the Claude API, demonstrates that an installation of an iOS or macOS app is a genuine, unmodified build of the app registered in the Claude Console. It takes place the first time the app uses Claude on a device, in this order:

1. The app requests a challenge from Anthropic.
2. It attests the device with Apple's `DCAppAttestService`.
3. It exchanges the verified attestation for a short-lived access token.

The beta Claude for Foundation Models Swift package, which requires the OS 27 betas, carries out these steps automatically.